An agent that needs a new tool partway through a conversation can take it on at that moment and still keep its prompt caching savings, Anthropic says. The reason given in the Claude changelog on July 24, 2026 is that the prompt cache survives when tools are added or removed from one turn to the next, so the tool list is free to change. This behavior comes from the Claude API beta for mid-conversation tool changes.